**Walkthrough: promoting an App Engine service from staging to production**

An App Engine service already reaches the Claude API in staging through Workload Identity Federation (WIF), which swaps a Google-signed identity token for a short-lived access token. Production is next. These steps don't apply to Claude Models on Google Cloud (Anthropic managed), which authenticates with Google Cloud credentials.

1. **Keep the existing issuer.** The federation issuer `https://accounts.google.com` covers every Google Cloud surface. Rules, not issuers, tell workloads apart.

2. **Give production its own federation rule.** A federation rule states which tokens Anthropic accepts. With one rule for staging and another for production, you can revoke either while the other environment keeps working.

3. **Collect two identifiers.** Note the address of the user-managed Google service account attached to the production workload, along with its full numeric unique ID. The address goes in `claims.email` and the ID goes in `claims.sub`, so a token has to agree with both.

4. **Create the rule** in the Claude Console's Workload identity page or through the Admin API:

```json
{
  "name": "gcp-inference-worker",
  "issuer_id": "fdis_...",
  "match": {
    "audience": "https://api.anthropic.com",
    "claims": {
      "sub": "104892101234567890123",
      "email": "inference-worker@my-project.iam.gserviceaccount.com"
    }
  },
  "target": {
    "type": "service_account",
    "service_account_id": "svac_..."
  },
  "workspace_id": "wrkspc_...",
  "oauth_scope": "workspace:developer",
  "token_lifetime_seconds": 600
}
```

   The `match` block identifies the account by its exact `sub` rather than by `subject_prefix`.

5. **Compare the audience.** The workload must ask the metadata server for exactly `https://api.anthropic.com`, the string in `audience`. The rule rejects tokens that Google issued for other consumers.

6. **Run the exchange** at `POST /v1/oauth/token`. Success returns an `access_token` beginning with `sk-ant-oat01-` and an `expires_in` value in seconds.